**Requirements sketch: a transcript store for a tool-using Claude API agent with thinking**

*Purpose.* The store saves each Claude API response and rebuilds the conversation for the next request. The agent uses thinking and calls tools.

**R1. Represent two kinds of thinking-related block.** A response produced with thinking can contain thinking blocks and can also contain redacted thinking blocks. The schema must have a place for each kind.

**R2. Assemble streamed blocks by the defined method.** How thinking and redacted thinking blocks stream is specified by the Claude API. The ingest code follows that specification when it builds a stored block.

**R3. Return blocks by the defined method.** Sending these blocks back to the API is specified too. The code that rebuilds a request follows those rules and does not invent its own format.

**R4. Respect the tool loop rules.** While the agent alternates between Claude's tool requests and tool results, four subjects are governed by rules: the blocks to send back, changes during a turn, tool choice, and the places where thinking appears. The store is directly involved in the first and the last, since it decides what is returned and must accept thinking wherever the rules allow it.

**R5. Record the model with each conversation.** Which earlier thinking blocks are kept depends on the model, so what the store holds and what a given model keeps are separate questions.

**R6. Count thinking in size estimates.** The context window is the space a conversation has to fit in, and thinking counts against it under documented rules. An estimate built only from visible text and tool results leaves that out. The estimator applies those rules together with the per-model behavior from R5.